**Where's the delete button for sessions on claude.ai/code? I can't find one.**

It's an item in a **⋯** menu, and Claude Code on the web offers it for cloud sessions in three places:

* **Sidebar**: hover over the session, open its **⋯** menu, and select **Delete**.
* **Open session**: open the **⋯** menu next to the session title and select **Delete**.
* **Archived sessions list**: go to https://claude.ai/code/sessions?surface=archived, hover over the session, open its **⋯** menu, and select **Delete**.

All three routes ask you to confirm first. Once deleted, the session disappears from claude.ai/code, and the deletion can't be undone.